The self-hosted Agent Proxy (public beta), which runs in your network, carries a runner's traffic in a Claude Code self-hosted environment. By default, the runner registers and polls through the proxy. Claude Code on the runner sends the session's requests to the proxy too, and that includes calls to the Anthropic API. A session is still able to reach whatever its runner's egress rule allows, so limit that rule to the proxy.